**We're rolling out Claude Desktop through our own cloud provider. Who decides which models show up in the dropdown, the users or me?**

You do, as the administrator. Claude Desktop on third-party (3P) builds the model picker in the Claude and Code tabs from your configuration. That configuration settles three things: which models the picker offers, which model and effort level each new conversation starts with, and which effort levels users can choose. All three are controlled with the keys under **Models** in the in-app configuration window. One of those keys is `inferenceModels`, which lists the models on offer, and the first entry of that list is the default model.